**How do I keep deleted sandboxes from leaving volumes and Secrets behind after self-hosted Claude Managed Agents on GKE switches to Agent Sandbox `v1beta1`?**

Update the owner references, which is the sixth and last step of the move. The loop finds `pvc`, `secrets`, `pods` and `services` objects whose first owner reference still names `agents.x-k8s.io/v1alpha1` and rewrites it. Run it for each environment's namespace:

```bash
for object in $(kubectl -n cma get pvc,secrets,pods,services -o jsonpath='{range .items[?(@.metadata.ownerReferences[0].apiVersion=="agents.x-k8s.io/v1alpha1")]}{.kind}/{.metadata.name} {end}'); do
  kubectl -n cma patch "$object" --type=json -p '[{"op":"replace","path":"/metadata/ownerReferences/0/apiVersion","value":"agents.x-k8s.io/v1beta1"}]'
done
```

Should an admission policy refuse the Secret edits, omit `secrets,` from the loop. Then, whenever a sandbox from before the move is deleted, delete the Secrets whose names start with `<sandbox-name>-nonce`, or its session can't get a new sandbox.